**Incident review: a dashboard that labeled inherited Claude limits "unlimited"**

*What happened.* An internal dashboard read one workspace's limits from Claude Platform's Rate Limits API, which is part of the Admin API. It used the Python SDK, with an Admin API key in `ANTHROPIC_API_KEY`:

```python
import anthropic

client = anthropic.Anthropic()

rate_limits = client.organization.workspaces.rate_limits.list(
    "wrkspc_01JwQvzr7rXLA5AGx3HKfFUJ"
)
```

That call reads `/v1/organizations/workspaces/{workspace_id}/rate_limits`, and iterating over the result pulls later pages automatically, so pagination was ruled out early. The response held two model groups, "Claude Opus 5.5" and "Claude Opus 4.x". Each set `requests_per_minute` to 1000 (organization value 4000) and `input_tokens_per_minute` to 500000 (organization value 10000000). Neither mentioned `output_tokens_per_minute`, and no `batch` group appeared. The dashboard filled those empty cells with the word "unlimited".

*Cause.* By default this endpoint returns only overrides, meaning values stored on the workspace itself. Whatever it omits comes from the organization. A limiter type missing from a group's `limits[]` takes the organization's value for that limiter, which is what happened with output tokens in both Opus groups. A group missing from `data` altogether has no override, and the organization-level limits for that group govern the workspace. An absent group is never a sign of unlimited capacity.

*Fix.* The dashboard now sends `include_inherited=true`, which adds the values that the workspace inherits, and it shows the origin of each number:

```python
rate_limits = client.organization.workspaces.rate_limits.list(
    "wrkspc_01JwQvzr7rXLA5AGx3HKfFUJ",
    include_inherited=True,
)

for entry in rate_limits:
    for limit in entry.limits:
        print(f"{limit.type}: {limit.value} ({limit.source.type})")
```

Each line now ends in `workspace` for a stored override or `organization` for an inherited value.